# Worked example: reviewing a draft IP allowlist

An admin of a Claude Platform organization plans to enable IP allowlisting, the beta feature that rejects covered requests from unlisted addresses. Her draft has three entries:

```
10.0.0.0/8
203.0.113.5
2001:db8::/16
```

A teammate reviews it before she opens the Claude Console.

**`10.0.0.0/8`** was meant to cover the servers. Its breadth is at the IPv4 limit of `/8`, but it is a private range, and the allowlist is for public addresses only. The replacement is the range that the servers' traffic exits from, here `203.0.113.0/24`.

**`203.0.113.5`** is the office's public address. A single address is a valid entry.

**`2001:db8::/16`** is too broad, because an IPv6 CIDR range can't be wider than `/32`. The team's IPv6 range is `2001:db8::/32`, which fits.

The reviewer then looks for gaps. The inventory should include data centers, CI systems, offices, VPNs, proxies and the workers of any self-hosted sandboxes, each with its public IPv4 and IPv6 addresses. The draft has no CI or VPN addresses. Saving would not reveal this: the settings page verifies only the admin's own current address, not servers or colleagues. Space is no obstacle, as the list accepts up to 1,000 entries.

One more candidate is a proxy that the team shares with others. The reviewer notes that listing it would potentially let an attacker use a leaked key through that proxy, so the team weighs that risk before adding the address.